**Enums, `?` and message text in Anthropic's Rust client**

If the possible values of something are known, Anthropic's Rust client library models them as an enum and avoids comparing strings. Message text sits next to the code that prints or returns it, so it does not get moved into a `const`. Example programs handle fallible results with the `?` operator and leave `unwrap` out. Contributors find these points in the style notes of the anthropic-sdk-rust repository's CLAUDE.md.